**What exactly is Claude Duet? Is it just another chat window?**

Claude Duet is a research preview of Claude that you message the way you'd message a person, either by typing or by recording a voice message. You tell it what you need, it does the work inside the apps you've connected, and it lets you know when something needs you. It is designed to ask you first before it sends a message, makes a payment, signs a document, or deletes anything. The preview is offered through a waitlist to people on Pro, Max, and Ultra plans in the US, India, Indonesia, Brazil, and Japan, and its features can change while the preview runs.